Claude Science files on Team and Enterprise plans are stored in the organization's account. The organization's retention policy governs how they are kept. Although the files aren't shared with other members unless the user shares them, the organization itself may be able to access them through data exports. The files in question are those a user attaches and those Claude makes, such as figures and tables.